**I'm building my first product dashboard and I've got the headline number up top. What actually belongs in the middle rows? I'm going by the metrics-review skill in Anthropic's product-management plugin.**

Below the North Star row, the metrics-review skill's dashboard layout has three middle rows. Row two is the scorecard for L1 metrics, the product's main health indicators, and for each key metric it shows four things: current value, change, target and status. Row three covers key funnels or conversion metrics as a visual funnel, so the drop-off at each stage is visible. Row four is for recent experiments and launches: it lists active A/B tests and recent feature launches along with their early metrics.